The ShipBob connector for Claude offers seven product tools, each starting with `products-`. They are `products-get-product`, `products-get-product-by-productid`, `products-get-variants-by-productid`, `products-get-taxonomy`, `products-get-taxonomy-by-id`, `products-get-packaging-requirement` and `products-get-parent-by-id`. Products are one of the four kinds of data, alongside orders, inventory and shipments, that the connector lets Claude access live across a merchant's ShipBob account.